Three channel leads at Rafael's company each keep their own copy of the approved messaging, and the copies no longer match. Rafael has the current versions in a Claude project, the space that holds reusable files and instructions for each chat started in it. That project also contains the announcement for next month's release, still under embargo and not yet meant for the channel leads.

On Team and Enterprise plans, Rafael can share the project with his team, so the channel leads all write from the same files. Sharing has a consequence, though: everyone he shares it with can open those files. The embargoed announcement must be left out of the project before he shares it, along with any other embargoed file the leads shouldn't see yet. The project's Project coordinator switch, if he sees one, must be off for sharing.